**Receiving pushed updates about an MCP task**

To hear about a task's status changes from the server, without a follow-up `tasks/get` call to fetch the details, a Model Context Protocol client using the Tasks extension opts in through `subscriptions/listen`. A server that pushes updates then sends messages that each contain the complete state of the task, which is why the extra round-trip is unnecessary. Those pushed messages are `notifications/tasks`.